A recruiting startup's agent fills in job-board forms and attaches PDF flyers. The developer wants it to navigate only to approved boards and upload only from one folder. The browser toolset class, in beta in Anthropic's Python and TypeScript SDKs, has a constructor option for each wish.

`url_policy` (`urlPolicy` in TypeScript) takes the URL policy that the developer writes. The SDK calls it ahead of every `navigate` to a URL, `navigate` being the browser tool that goes to an address. `file_policy` (`filePolicy` in TypeScript) sets the upload roots and whether download paths are exposed, so the flyer folder belongs there. In Python, with `MyBrowser` as the developer's driver class and `backend` and `url_policy` defined by them:

```python
with MyBrowser(backend, url_policy=url_policy) as browser:
    ...
```

The URL policy covers `navigate` only, so clicked links and redirects don't reach it.